The Python SDK's `list` method on `client.beta.organization.external_storage` returns External Storage, which is the Admin API's term for buckets registered under Enterprise Frontier Safeguards (EFS). Passing `user_profile_ids` restricts the results to the given customers, and the result can be looped over directly. This example prints each bucket's ID for one customer:

```python
client = anthropic.Anthropic()

for storage in client.beta.organization.external_storage.list(
    user_profile_ids=["uprof_011CZkZCu8hGbp5mYRQgUmz9"],
):
    print(storage.id)
```